Two limits shape any report built on an organization's Claude Code usage metrics. First, figures may trail real activity by as much as 1 hour, a delay that is there for consistency, so the latest sessions can be absent from a query for today. Second, each request returns one day, so comparing Monday with Tuesday means two requests with different dates. The date goes in the `starting_at` parameter of the Claude Code Analytics API.